**MCP auth failed in my session. Does it ever try again?**

Yes. In Claude Managed Agents, when a vault credential (a secret stored in Anthropic's managed credential store) is invalid for a declared MCP server, the session is still created and a `session.error` event reports the auth failure. Authentication is then retried at a specific moment: the next transition from `session.status_idle` to `session.status_running`. So the retry is tied to the session's status changing, and the next attempt comes when the idle session starts running again. If you are following the event stream to see when the second attempt happens, that idle-to-running change is the point to look for.